**When Claude's frontend designs come out generic**

Safe, generic frontend designs from Claude reflect its defaults rather than a lack of design skill, and prompting can change them. Three techniques reliably help: aim the prompt at particular design dimensions, give concrete inspirations to draw from, and name the common defaults to avoid. Both the diagnosis and the techniques come from an October 21, 2025 Claude Cookbook guide, with example code that uses `claude-sonnet-5-5`, titled "Prompting for frontend aesthetics."